A language-tutoring app's developer wants to investigate prompt cache misses only when they occur. The plan is to send ordinary requests, wait for `usage.cache_read_input_tokens` to reach zero, and then ask the Claude API to compare the next request with the previous response.

That plan leaves nothing to compare. Cache diagnostics, the feature that reports where two consecutive prompts diverged, relies on a fingerprint (hashes and token-count estimates) stored under each response `id`. The `diagnostics` object in the request is the opt-in. A fingerprint is stored only when the object is present, and requests that omit it leave nothing behind.

The tutor app should therefore send `diagnostics` on every turn of a lesson. The opening turn sets `"previous_message_id": null`, and each later turn sets it to the `id` of the response just before. Every request then leaves a fingerprint for its successor.